Web fetch, Claude Platform's tool for reading webpages and PDFs, is switched on differently in each product. A Messages API request has it only when a `web_fetch` entry is added to `tools`, as in this Python argument:

```python
tools=[{"type": "web_fetch_20260318", "name": "web_fetch"}]
```

Managed Agents includes it in the agent toolset by default. There the tool comes without `max_uses`, `citations` or `cache_control`.